**How a Clinical Trial Forecast helper gets a finished prompt**

A helper agent working on one step of Clinical Trial Forecast (a skill from the anthropics/life-sciences repository, in which separate sub-agents do each step) needs a prompt with no blanks left in it. It does not edit the templates in `prompts/` itself. Its brief points to a file that already holds the complete prompt for the step, and its instruction is to read that file and do what it says. Each `{{placeholder}}` in it was replaced using `project.json` and the files on disk, and the tool responsible is `scripts/ft_tools.py`.